**A prompt for answering questions about charges**

When a customer writes about a charge, the reply should acknowledge that specific issue first, explain any charges or discrepancies clearly, and lay out concrete next steps with a timeline. Payment options go at the end if they are relevant, and the tone stays professional but friendly. Those instructions, under the role "You are a billing support specialist.", make up the "billing" route prompt in the Python routing example of "Basic workflows", a Claude Cookbook recipe published December 19, 2024. The example picks a team prompt for each support ticket and is meant to demonstrate routing rather than serve as production code.